Students at a sailing school send question after question about one thick seamanship handbook, and instructors want each reply tied to its supporting text. The developer sends the identical handbook every time and would like that repetition to pay off.

One `document` block in the Claude Messages API can enable citations (pointers to supporting passages) and prompt caching together. With the Python SDK:

```python
client = anthropic.Anthropic()

response = client.messages.create(
    model="claude-opus-5-6",
    max_tokens=1024,
    messages=[
        {
            "role": "user",
            "content": [
                {
                    "type": "document",
                    "source": {
                        "type": "text",
                        "media_type": "text/plain",
                        "data": long_document,
                    },
                    "citations": {"enabled": True},
                    "cache_control": {"type": "ephemeral"},
                },
                {"type": "text", "text": "When should I reef the mainsail?"},
            ],
        }
    ],
)
```

Here `long_document` is a string holding the handbook, and the question follows in its own `text` block. `claude-opus-5-6` can answer with citations while the document content is cached, and subsequent requests using the same handbook benefit. The handbook has to reach the minimum cacheable length for that to happen.